**Can an admin key reach chats that are already gone?**

*Surely the Claude Compliance API sees more than end users do? I figured expired or deleted chats would still be retrievable there.*

They aren't. The Compliance API can't return chat or file content that your organization's claude.ai retention policy has already removed, and it can't return content that has been deleted.

Each route to loss calls for its own export timing. If your eDiscovery horizon is longer than your content-retention policy, export chat and file content before the retention window expires. If content must survive deletion, for example under a legal hold, archive chat, file, artifact, and remote session content as you ingest it, since a user can delete chat content sooner than the policy would.